Hold off on creating user profiles (Claude Platform's per-customer records for attributing Claude API requests) if the outside people who use your product have no way to direct or prompt the model. That case needs a conversation first. Two other questions go to the same place: whether the models you offer fall under the rule that terms are needed before offering end customers zero data retention in promptable offerings, and what date applies for setting up profiles. For all three, the contact is your Anthropic account team.